# Deciding What to Do When a Zoom WebSocket Closes

The partner-built Zoom plugin in Anthropic's knowledge-work-plugins GitHub repository includes a websockets skill. Its connection management reference lists five common close codes, which are the numbers a client receives when a WebSocket connection to Zoom ends. Each code points to a different response.

| Code | Meaning | What to do |
|---|---|---|
| 1000 | Normal closure | Treat it as a clean shutdown |
| 1001 | Going away | The server is shutting down, so reconnect |
| 1006 | Abnormal closure | A network issue occurred, so reconnect |
| 1008 | Policy violation | Check whether the token is valid |
| 1011 | Internal error | The server failed, so retry later |

The reference turns these decisions into a `switch` inside the `close` handler:

```javascript
ws.on('close', (code, reason) => {
  switch (code) {
    case 1000:
      console.log('Connection closed normally');
      break;
    case 1001:
    case 1006:
      console.log('Connection lost, reconnecting...');
      scheduleReconnect();
      break;
    case 1008:
      console.log('Auth error - refreshing token');
      refreshTokenAndReconnect();
      break;
    default:
      console.log(`Unexpected close: ${code} - ${reason}`);
      scheduleReconnect();
  }
});

ws.on('error', (error) => {
  console.error('WebSocket error:', error);
  // The 'close' event will follow, handle reconnection there
});
```

**If the code is 1000,** write a log line and take no further action.

**If the code is 1001 or 1006,** the connection was lost, and `scheduleReconnect()` is the right call.

**If the code is 1008,** handle it as an authentication error with `refreshTokenAndReconnect()`.

**For anything else,** log the code and reason as an unexpected close and schedule a reconnect. Code 1011 has no `case` of its own in this handler, so it reaches the `default` branch.

**If an `error` event fires,** only log it. The example leaves reconnection out of the `error` handler because a `close` event will follow, and that is where reconnection is handled.